Whether a company runs Claude Console for API development or Claude Enterprise for apps like claude.ai, two administrative needs have the same answer. Getting a credential so code can manage the organization means getting an Admin API key or token. Pulling figures on tokens used and money spent means calling the Usage and Cost Analytics API. Neither one is restricted to a single organization type, although a Console organization and an Enterprise organization each have their own variety of Admin API key.